**Claude Ship**

Claude Ship is a set of agents whose job is to help get your team's GitHub pull requests ready to merge. The set has three members:

- Code Review
- PR Steward
- Claude Approvals

The name Claude Ship refers to these three agents as a group, and the pull requests they work toward merging are on GitHub.